Flipping through a quarterly deck, a finance analyst notices the heading jumping slightly from slide to slide and the numbers along each chart changing style. The pptx skill in Anthropic's anthropics/skills GitHub repository, which guides Claude in making PowerPoint decks, treats both as mistakes to avoid.

For titles, content slides with the title at the top put it at the same position, font, size and alignment on every slide. A different slide type may place it differently, for example a section divider with the title mid-slide.

For charts, axis labels and data labels use the same color, font and size on every chart in the deck. Variation is allowed only where a chart needs it: a second axis, a highlighted series, or a label sitting on a dark bar. The analyst's revenue and cost charts would therefore match, apart from such cases.